**`ActionsManager` in the email-agent demo**

`ActionsManager` is the backend component that executes one-click actions in the email-agent demo from `claude-agent-sdk-demos`. Its workflow in the Actions Specification (v2) has seven steps:

1. Look up the action instance, the parameter-filled object the agent created.
2. Load the template by `templateId`.
3. Create an `ActionContext` with full capabilities.
4. Call the template's `handler(params, context)`.
5. Log the execution to `.logs/actions/`.
6. Return the result to the client.
7. Inject a result message into the chat session.